A nonprofit coordinator has ten free minutes and a newly installed copy of the Claude desktop app. His first idea is to test it with a made-up request.

Anthropic's Claude Cowork product guide advises against that: "Don't start with a toy prompt." It recommends picking one real task that he was about to do himself and handing it to Claude Cowork. Its reason is that one real task teaches more about Claude Cowork's strengths, weaknesses, and the kind of context it needs than ten demos. The guide suggests three starters:

- Point it at a folder of PDFs and ask for a one-page brief.
- Ask for a status update drafted from last week's messages in one Slack channel.
- Give it a messy spreadsheet, and ask it to clean the columns and produce a chart.